**Can we ship the SDK bump this sprint and fix breaking changes for Claude API version 2026-10-21 next sprint?** Our integration is on `2023-06-01`, and my lead wants two small releases.

Ship them as one release. The version upgrade should go out together with your fixes for the breaking changes. The work itself has three steps, in this order:

1. Switch to `2026-10-21`, by upgrading your SDK to the first version that uses it or, without an SDK, by setting the `anthropic-version` header.
2. Go through the breaking changes and update your code for each one that affects you. Also make the code changes that the new SDK or CLI version needs.
3. Test the integration against `2026-10-21` before you release.